**Which service tiers can I filter on in the Claude API cost analytics? Just standard, batch and priority?**

There are six. The `service_tiers[]` filter on `GET /v1/organizations/analytics/cost` accepts `batch`, `flex`, `flex_discount`, `priority`, `priority_on_demand` and `standard`. To see cost broken out per tier, add `group_by[]=service_tier`. This example restricts the report to two tiers and separates them:

```
GET /v1/organizations/analytics/cost?starting_at=2026-09-01T00:00:00Z&service_tiers[]=priority&service_tiers[]=priority_on_demand&group_by[]=service_tier
anthropic-beta: analytics-usage-cost-2026-08-24
```

Get Cost By Dimension is a beta endpoint, which is why the header is needed. Call it with an Admin API key or a key that has the `read:analytics` scope. An organization with HIPAA readiness enabled gets a 400 error.